**Worked example: a study path for connecting Claude to tools**

A developer wants to learn how to give Claude tools on Google Cloud's Vertex AI and then build an agent. She enrolls in the Claude Academy course "Claude with Google Cloud's Vertex AI" and picks three of its sections.

**Step 1: "Tool use with Claude".** She begins with tool functions and tool schemas, then works through handling message blocks and sending tool results. Multi-turn conversations with tools and using multiple tools come next. The final lessons each treat a particular tool or use: the batch tool, tools for structured data, the text edit tool and the web search tool. She then takes the 5-minute quiz, labeled Quiz 4 of 9.

**Step 2: "Model Context Protocol" (MCP).** Here she studies MCP clients, defining tools with MCP, the server inspector and implementing a client. Further lessons cover defining resources, accessing resources, defining prompts and using prompts in the client.

**Step 3: "Agents and workflows".** The lessons take her through parallelization workflows, chaining workflows and routing workflows, and then agents and tools, environment inspection, and workflows vs agents.

**Counting her progress.** Every topic section ends in a quiz, so this path gives her three of the course's 9 quizzes. Five topic quizzes remain from the other five topic sections, along with the final assessment quiz. The course lists a completion badge after that final assessment.